**Q: Our endpoint detection agent runs in monitor-only mode on company laptops. Does that pass for Specialized Access in Anthropic's Cyber Verification Program?**

The agent alone does not pass in that mode. Under Specialized Access, Approved Users must reach the Granted Workspace (the workspace covered by the grant) only from devices your organization controls and manages, never personal ones. Those devices must receive automatic or regularly scheduled operating-system updates. Each device must also run one of these:

- application allow-listing or deny-listing in enforce mode
- an endpoint detection and response agent in block or prevent mode

Switch the agent to block or prevent mode, or run allow-listing or deny-listing in enforce mode. A managed virtual desktop or enclave that meets this standard also qualifies.